**My IDE is open, but Claude Code's auto-connect can't find it. What can I try?**

Try turning off the lockfile check. While connecting, Claude Code validates IDE lockfile entries, and the environment variable `CLAUDE_CODE_IDE_SKIP_VALID_CHECK` set to `1` makes it skip that validation. The variable is intended for the situation you describe, where auto-connect doesn't locate an IDE that is in fact running. Set it before you launch:

```bash
export CLAUDE_CODE_IDE_SKIP_VALID_CHECK=1
claude
```

On Windows CMD, use `set CLAUDE_CODE_IDE_SKIP_VALID_CHECK=1` and then run `claude`.